**Where the app-specific values come from**

Setup values for Linked billing (beta; charges Claude API requests to a customer's organization) have different origins. The client assertion, a JWT for requests to `auth.claude.com`, is issued by the developer's identity provider. Two other values describe the OAuth app itself and must be swapped into the samples in place of the ones printed there: the client ID and the redirect URI. Both are taken from the app's page in the Claude Console.